**Q: What are the steps to get Claude Opus 5.5 running in fast mode on Microsoft Foundry with self-hosted Claude Managed Agents?**

With the `foundry` provider, fast mode is a separate model, so you set it up as one:

1. Deploy `claude-opus-5-5-fast` in Microsoft Foundry, using exactly that name.
2. Add its ID to your server's YAML settings file, then apply the change:

   ```yaml
   models:
     settings:
       claude-opus-5-5-fast: {}
   ```

3. Change each agent's model to `claude-opus-5-5-fast`, and omit `speed` (`Speed` in C# and Go).

Every request to this model runs in fast mode at more than the standard price. Leave `fast_supported` off the standard `claude-opus-5-5` model, because setting it there makes every turn fail for agents that request fast mode.